`limit` and `page` are the two optional query parameters of the Claude API's beta List Federation Rule Workspaces endpoint. `limit` is a number of results per page, with a default of 20, a minimum of 1 and a maximum of 100. `page` is a string, an opaque cursor taken from the `next_page` field of an earlier response. On this endpoint both are accepted without having any effect, because all workspace enablements of the federation rule arrive in one response.